**Signing a user out versus removing the user**

An administrator working in Python may need either to sign an organization user out or to remove that user, and the Anthropic Python SDK treats these as two beta calls. Signing out is a POST to /v1/organizations/users/{user_id}/sign_out, whose result is a `BetaOrganizationUser`. Removal is a DELETE on /v1/organizations/users/{user_id}, whose result is a `UserRemoveResponse`. The matching methods on `client.beta.organization.users` are named `sign_out` and `remove`.

```python
# client: an Anthropic Python SDK client
user = client.beta.organization.users.sign_out(user_id)   # BetaOrganizationUser
result = client.beta.organization.users.remove(user_id)   # UserRemoveResponse
```